Anika is a market analyst with a Claude project full of internal sales reports. She likes to have Claude compare those reports with current public information and reason carefully through the differences. Because the project has grown large enough to change modes, she has been copying excerpts into a separate chat whenever she wants Claude to look things up online.

She can stop copying. Her project is using retrieval augmented generation (RAG), which activates when project knowledge approaches or exceeds the context window limit and lets Claude search the uploaded files for what it needs. RAG for projects works with all Claude features, including web search, extended thinking, and Research. Anika can stay inside the RAG-enabled project and use those features alongside her reports. RAG for projects is available on the Pro, Max, Ultra, Team, and Enterprise plans.